An online chess school's developer is tempted to dump the whole data wiki into reusable guidance for Claude. The wiki is huge, and he cannot tell which parts matter for lesson-attendance queries.

A better filter exists when building an Agent Skill on Claude Platform, which is a set of instructions in `SKILL.md` that Claude reads when relevant. He first solves one real analysis by normal prompting with "Claude A," the instance that will help author the Skill. Along the way he notices the context, preferences and procedural knowledge he has to supply, above all whatever he supplies repeatedly. The parts that would help similar future tasks belong in the Skill.

For a BigQuery analysis, that material might be table names, field definitions, common query patterns and filtering rules such as "always exclude test accounts." He then asks Claude A to create a Skill capturing that pattern.